`ContextualVectorDB` is the Python class in the Claude Cookbook guide "Enhancing RAG with contextual retrieval" (published September 13, 2024) that asks Claude for a short context per chunk before embedding it. During ingestion it adds up each response's `usage.input_tokens`, `usage.cache_read_input_tokens` and `usage.cache_creation_input_tokens` under the keys `input`, `cache_read` and `cache_creation`. Once the run ends, it reports cache reads as a percentage of all three counts combined, and reports 0 when that total is zero.

```python
total_tokens = (
    self.token_counts["input"]
    + self.token_counts["cache_read"]
    + self.token_counts["cache_creation"]
)
savings_percentage = (
    (self.token_counts["cache_read"] / total_tokens) * 100 if total_tokens > 0 else 0
)
```